The Keenable plugin for Claude has three components, as its marketplace listing shows them. One is a connector named Keenable, which connects to `api.keenable.ai`. The other two are skills: `keenable-deep-research`, for cited research across multiple sources, and `keenable-web`, for searching and reading the web. Together they make up what is included when the plugin is added to Claude.